**Q: I build agents that run long chains of tool calls. Did Anthropic say anything about how Claude Sonnet 4's 1M token context applies to that kind of work?**

A: It did, under the label "context-aware agents," one of three use cases in the August 12, 2025 announcement. Anthropic described these as agents that maintain context across hundreds of tool calls and multi-step workflows. With up to 1 million tokens of context on Claude Sonnet 4, it said, developers can include complete API documentation, tool definitions and interaction histories without losing coherence. The other two use cases that Anthropic named were large-scale code analysis and document synthesis.